**If my driver talks to a hosted browser service, what changes security-wise for the browser toolset in Anthropic's Python SDK?**

Two things shift with `browser_toolset_20260801`. The first is the network boundary. Egress rules (limits on outbound hosts) and isolation belong to the provider, so any request that your driver's interception misses can reach whatever the provider's network can reach.

The second is uploads. A hosted browser has no way to mount your upload roots, the directories that `file_upload` may draw from. Either refuse uploads by path and use `document_ids`, or check the paths on the side where the browser runs. The shipped `BetaLocalFilePolicy` judges paths on the machine that runs the SDK, which is not where a hosted browser lives.